**Worked example: calculating monthly Claude Platform credit by plan**

Claude's Max, Ultra, and Team plans each include monthly API credit for the Claude Platform, and the amount is set in one of two ways. Max and Ultra have flat figures: $100 a month for Max and $200 a month for Ultra. Team credit is counted by seat, at $20 for each Standard seat and $100 for each Premium seat, with the total pooled and capped at $500 a month.

| Subscription | Calculation | Monthly credit |
|---|---|---|
| Max | Flat amount | $100 |
| Ultra | Flat amount | $200 |
| Team, 5 Standard seats | 5 × $20 | $100 |
| Team, 10 Standard and 2 Premium seats | $200 + $200 | $400 |
| Team, 5 Standard and 5 Premium seats | $100 + $500 = $600 | $500 (capped) |

The Team rows use illustrative seat counts. Five Standard seats produce a pool equal to the Max amount. Ten Standard and two Premium seats stay under the limit, so the full $400 applies. In the last row the seats add up to $600, and the cap reduces the pool to $500. A Team plan reaches that ceiling with 25 Standard seats or with 5 Premium seats.

Whatever the amount, it is claimed by linking a Claude Console organization. That link is made under Organization settings > Billing for Team, and under Settings > Billing for Max or Ultra.